**The skills report gave me five product values, so plugins and artifacts should have the same five, right?**

No, each of those Claude Enterprise analytics endpoints has a shorter list. On `/plugins`, the `product` value is only ever `cowork`, `claude_code` or `chat_cowork_unified`, because those are the only surfaces with plugin attribution. On `/artifacts`, you will see only `chat`, `claude_code`, `cowork` and `chat_cowork_unified`, which are the surfaces that create artifacts. So `chat` never occurs on `/plugins`, and `office_agent` occurs on neither endpoint. The full set of five, including `office_agent`, applies to Get Skill Usage (`/v1/organizations/analytics/skills`). The value `chat_cowork_unified` stands for Chat and Cowork unified, meaning Cowork's features inside claude.ai chat.